Regenerating the JWT token is the remedy the Zoom plugin's Linux troubleshooting guide prescribes when a Zoom Video SDK app cannot get into a session and receives no explanation. The suspects it names are an expired token, wrong SDK credentials, an invalid JWT, and a mismatch between the session name and the token's `tpc` claim. All four appear under the message "Failed to join session". If the app instead reports "Authentication failed", the guide directs attention to SDK_KEY and SDK_SECRET in the JWT generation code.